The Claude 3 Model Card and the Claude 2 Model Card are Anthropic's detailed documentation for the Claude 3 and Claude 2 models. Their titles use "Model Card" rather than "System Card". The Claude 3 Model Card includes the 3.5 addendum and is at https://www.anthropic.com/claude-3-model-card, while the Claude 2 Model Card is at https://www.anthropic.com/claude-2-model-card.